The `inference_geo` parameter pins model inference to a specific geography on Claude Platform on AWS, the Claude API platform that Anthropic operates and customers reach through an AWS account. It is set for each request. An application that wants all of its inference pinned therefore includes `inference_geo` in every call that it makes to the platform.